**Q: Short checklist for response-handling code on Claude Sonnet 5.6?**

Any Messages API response from Claude Sonnet 5.6 can start with `thinking` blocks, which leads to three checks:

1. **Select blocks by `type`.** Code that reads `content[0].text` breaks when a `thinking` block comes first.
2. **Return thinking blocks unchanged.** In tool-use loops, pass every `thinking` block back as received, including the empty ones.
3. **Look at the stop reason.** Thinking counts toward `max_tokens`, so a response can stop with `stop_reason: "max_tokens"` before any text.

This Python snippet covers the first and third checks:

```python
print(f"Stop reason: {response.stop_reason}")
for block in response.content:
    if block.type == "text":
        print(block.text)
```